Claude, Anthropic's AI assistant, can review a contract for redlining and negotiation in the way a legal team would. Redlining means marking up an agreement with proposed changes. During such a review, Claude does three things: it flags risks in the terms, it suggests protective edits to the language, and it explains in plain English what the terms imply for the business. A startup reading a vendor services agreement, for example, can use that review to decide what to push back on before signing.